**Learning the Admin API once for a team that uses several languages**

A team with services in Ruby, Java and C# does not need a separate mental model per SDK to manage its Anthropic organization. Common Claude Admin API operations keep one shape, and only the spelling shifts: listing members is `client.beta.organization.users.list(limit: 10)` in Ruby and `client.beta().organization().users().list(params)` in Java. SDK releases dated August 26, 2026 or later include the API. The Python form serves as the pattern, starting with the call that fetches organization info, `org = client.beta.organization.retrieve()`.